Keeping the console free of extra messages is essential for a C# Model Context Protocol (MCP) server on the STDIO transport, because stray text on stdout breaks its JSON-RPC messages. The method that creates the `ApplicationHostBuilder` affects this. A STDIO server should avoid `CreateDefaultBuilder` and call `CreateEmptyApplicationBuilder`, while servers on other transports don't need this precaution.

```csharp
var builder = Host.CreateEmptyApplicationBuilder(settings: null);

builder.Services.AddMcpServer()
    .WithStdioServerTransport()
    .WithToolsFromAssembly();
```